Half of a robotics lab's researchers reach their git server with SSH keys, and the other half use stored HTTPS logins. The lab's maintainer wonders how to control which method Claude Code uses to fetch her plugin marketplace.

The form of the address in the `/plugin marketplace add` command she sends decides it. An address shaped like `git@host:path.git` clones over SSH, while `https://example.com/repo.git` clones over HTTPS, so she can give each group the matching form.

GitHub's `owner/repo` shorthand behaves differently. Claude Code first probes with `ssh -T git@github.com` and clones over SSH if that succeeds. When the probe fails, or the SSH clone itself fails, it usually clones over HTTPS. The shorthand always means github.com, so a marketplace on another host needs the full URL.